"Rate how bad this is" was the instruction that a developer at a book-club app gave Claude, with no scale attached. The team then had no agreed meaning for any score.

Anthropic's Python content moderation example `assess_risk_level(message, unsafe_categories)` defines both the scale and what it measures. It asks Claude to assign a risk level based on its confidence that the message should be moderated under the defined unsafe categories, which are the kinds of content the app disallows. After the message in `<message>` tags and the categories in `<categories>` tags, the prompt says:

```text
Assign a risk level based on your confidence that the user's message should be moderated
based on the defined unsafe categories:

0 - No risk
1 - Low risk
2 - Medium risk
3 - High risk
```

With these four levels fixed, the book-club app can filter some comments automatically and send others to human review according to the assessed level.